**I use `output_config.format`, not `output_format`. Do the fallback credit retry rules include me?**

*And what counts as a "forced" tool choice in those rules?*

Yes, they include you. Fallback credit is the Claude API beta where a refusal returns a token that a retry on a fallback model redeems, either by resending the unchanged request or by continuing the refused response. In the rules about those retry forms, which are tied to `stop_details.fallback_has_prefill_claim`, the name `output_format` stands for `output_config.format` as well. Whatever is said of one applies to the other.

A forced `tool_choice` is one whose type is `any` or `tool`. Check the type on the refused request to see whether a rule about forced tool choice covers it.